**What happens when a Claude scheduled task hits an approval prompt?**

*My scheduled task in Claude uses a connector to our SharePoint, and it runs while I'm away. If one of the connector's tools needs my OK partway through, what does the run do?*

It can go either way. A connector gives Claude access to a tool your team uses, and when one of its tools needs your approval during a scheduled run, the run may wait for your answer, or it may finish without that tool. A completed run therefore may not have used every tool you expected. Check each draft against its export before sharing it, and look at the task's approval mode, since scheduled tasks have their own.